# The Claude Files API: What It Stores and What It Costs

The Files API on Claude Platform holds uploaded files so that Messages API requests can point to them. An application uploads a file once and receives an identifier. Later requests place that identifier in a content block as `file_id`, so the same file does not have to be uploaded again for each API call. An application that asks many questions about one report uploads the report a single time and references it in every request.

Two limits govern storage. A single file can be at most 500 MB, and an organization can store 1 TB in total. Because the total is counted per organization, every application in that organization draws on the same allowance.

An uploaded file stays available until one of two things happens: someone deletes it, or it reaches its expiry. Expiry is optional, so a file uploaded without one persists until it is deleted.

Billing separates managing a file from using it. Uploading, listing and deleting files are free operations. The content of a file is billed as input tokens when it is used in a Messages API request. Referencing a file by `file_id` therefore saves the repeated upload, while the content still counts as input in the messages that use it.

Availability depends on the platform. The Files API is not offered on Amazon Bedrock or on Google Vertex AI, so an application running through either of those cannot rely on `file_id` references.